A hobbyist builds a tiny unit conversion tool for the Model Context Protocol (MCP). It takes a number and returns a number, and she finds it odd that something so small should carry the machinery of a connection that stays open and remembers its caller.

Her objection is the one addressed by the "pay as you go" model in SEP-2575, "Make MCP Stateless", created on 2025-06-18. Under this model for protocol complexity and state, simple stateless features are what MCP provides by default. The overhead of stateful, long-lived connections is introduced only in cases that actually require that functionality. A converter whose requests carry everything they need fits the default. Since the SEP is Final and preserved as a historical record, she should build against the current MCP specification.